**Reading a row to answer questions about a plugin**

How many people used this plugin or skill in the last 30 days? In the Inventory table of a Claude Team or Enterprise organization's Organization settings, that count is under Users (30d). Who can use it, whether everyone or specific groups, is under Audience. The connectors and tools it uses are under Capabilities. Its marketplace or repository is under Source, which says Member when a member created it, and in that case the creator appears with the item's name under Name.